The evaluation dataset in the Claude Academy course "Claude with Google Cloud's Vertex AI" is a JSON array of objects. Every object has a `"task"` property, and its value describes what Claude should accomplish. An array holding one entry looks like this:

```json
[
    {
        "task": "Create a Python function to extract the AWS account ID from an ARN"
    }
]
```

Further objects of the same shape follow in the array, and their task descriptions are the inputs fed into the prompt under test.